**Side by side: the regex and BM25 variants of Claude's tool search tool**

The tool search tool, which lets Claude discover tool definitions on demand instead of reading all of them up front, comes in two variants. They differ in how Claude phrases a search.

| | Regex | BM25 |
|---|---|---|
| `type` | `tool_search_tool_regex_20251119` | `tool_search_tool_bm25_20251119` |
| `name` | `tool_search_tool_regex` | `tool_search_tool_bm25` |
| What Claude writes | Regex patterns | Natural language queries |
| Maximum length | 200 characters | 500 characters |
| Models | Claude 4.5 and later | Claude 4.5 and later |

Enabling either variant takes one entry in the `tools` list of a Messages request. That entry consists of a `type` and a `name`, with no description or schema:

```json
{
  "type": "tool_search_tool_regex_20251119",
  "name": "tool_search_tool_regex"
}
```

```json
{
  "type": "tool_search_tool_bm25_20251119",
  "name": "tool_search_tool_bm25"
}
```

To see the difference, imagine a request about querying a database. Under the regex variant, Claude could construct the pattern `"database.*query|query.*database"`, which matches the two words in either order. Under BM25, Claude would describe the wanted tool in ordinary words.

The choice of model does not force the choice of variant, since both have the same compatibility. Supported models include the recent `claude-opus-5-6`, `claude-sonnet-5-6`, `claude-haiku-5-5`, `claude-fable-5-2` and `claude-mythos-5-2`. Earlier ones are supported too, among them `claude-haiku-4-5-20251001`, `claude-opus-4-5-20251101`, `claude-sonnet-4-6` and `claude-opus-4-8`.